# Worked Example: Denying a Tool Call with Inference Hooks

A Claude Enterprise organization runs an AI security server for Inference hooks, which Anthropic calls over HTTPS for verdicts. Midway through a response, after some text has been delivered, a tool call frame arrives asking whether the pending tool calls may run. The server verifies the signature and its policy says no.

A first draft of the handler returned an HTTP error status. That is a webhook failure, so the organization's failure handling setting would have decided the outcome in place of the server. A second draft sent HTTP 200 with `"action": "reject"`, which fails the same way because only `allow` and `deny` are recognized. The working response is HTTP 200 with this body:

```json
{
  "action": "deny",
  "deny_reason": "This tool call isn't permitted by your organization's policy.",
  "reference_id": "scan_01HXPT4R9V"
}
```

Tool call frames follow the same verdict rules as prompts. This deny stops every tool call in the frame and ends the response with the error that a denied prompt would produce, `deny_reason` included. The text that the user received before the first tool call remains. An `allow` would have let the calls run and the response continue.

The value `scan_01HXPT4R9V` works as a `reference_id` for three reasons: it is under the 50-character limit, it uses only characters from `[A-Za-z0-9._:/-]`, and it reveals no request content or personal data. The user never sees it. It appears on the `inference_hooks_request_denied` compliance activity for this denial, where the team can match it to the server's own evaluation.